Users of a gardening assistant keep mentioning what they planted and where, and its developer keeps a running notes string in Java that is glued onto every prompt. The Claude API has a memory tool, and declaring it on a request takes one builder call in the Java SDK.

```java
import com.anthropic.models.messages.MemoryTool20250818;

// on the MessageCreateParams builder
.addTool(MemoryTool20250818.builder().build())
```

The builder is called with no setters before `build()`. The memory tool is non-beta, so the class comes from `com.anthropic.models.messages`, and the request is sent with `client.messages()`. A project that also uses beta features has to watch its imports here: `com.anthropic.models.beta.messages` defines its own `MessageCreateParams`, and the gardening assistant's memory request uses the non-beta class of that name.